`ClaudeOrchestratorSpawnHookFailing` is a warning-severity sample Prometheus alert for the orchestrator, the optional process that starts runners as sessions queue in a Claude Code self-hosted environment (public beta on Team and Enterprise plans). It fires on more than 3 `spawn-runner` hook failures in 5 minutes on a pod, once that has held for 5 minutes. Tune the threshold for your fleet size.

```yaml
- alert: ClaudeOrchestratorSpawnHookFailing
  expr: sum by (pod) (increase(claude_code_self_hosted_orchestrator_spawn_hooks_total{result!="ok"}[5m])) > 3
  for: 5m
  labels: {severity: warning}
  annotations:
    summary: "Orchestrator {{ $labels.pod }}: >3 spawn-runner hook failures in 5m"
```